**`provider_config` types for CMEK external keys**

The `type` value inside `provider_config` names the key service that holds a customer-managed encryption key (CMEK) when it is registered as an external key through the Claude Platform Admin API. Use `"aws"` for AWS KMS, `"gcp"` for Google Cloud KMS, and `"azure"` for Azure Key Vault. The key must already exist in that service before registration. An AWS value in the Python SDK looks like this:

```python
provider_config = {"type": "aws", "kms_arn": "<key-arn>"}
```